Amara writes Python for data pipelines and has never installed a JavaScript runtime on her laptop. She wanted current library documentation inside Claude Code but assumed that any such plugin would make her set one up first. The Context7 plugin, maintained by Upstash, does not. It connects Claude Code to Context7's hosted remote MCP server, the service that provides the plugin's documentation tools, at this address:

```
https://mcp.context7.com/mcp
```

Because the server is hosted remotely rather than run on her machine, no local Node.js, npm or npx is required. Amara can use the plugin's two tools, `resolve-library-id` and `query-docs`, with none of those three programs installed.